**Q: My agent runs a tool loop: fetch a record, think, fetch another, decide. Am I locked out of the Batch API?**

Not necessarily. The Claude Batch API needs independent, single-shot requests, so a synchronous loop can't go in as is, but you can reshape it. The Claude Cookbook guide "Cost Optimization on the Claude API" (August 9, 2026) did this for a claims adjuster agent. It pre-fetched every record the loop could have asked for, inlined them in one user message per claim, and attached only the terminal tools, meaning those that record the final decision. The shared system block got an explicit cache breakpoint. Each request's `params` in Python included:

```python
"system": [
    {
        "type": "text",
        "text": SYSTEM_PROMPT,
        "cache_control": {"type": "ephemeral"},
    }
],
"tools": terminal_tools,  # decision tools only
"messages": [{"role": "user", "content": case_file}],  # pre-fetched records
```

This works only when the inputs can be fetched up front.